**Troubleshooting: a tunneled MCP server runs in Managed Agents, but the Messages API version lacks a beta header**

*Situation.* A team reached a private Model Context Protocol (MCP) server through an MCP tunnel on Claude Platform, a research-preview feature that connects a workspace to MCP servers inside the team's own network. They first attached the tunnel to a Claude Managed Agents session in the Claude Console. A Python call to the Messages API was then written for the same server, with no beta value.

*Cause.* The two APIs have different listed requirements. Managed Agents supports tunnels on all models at research preview status, and the feature's `mcp-client-*` headers are listed for the Messages API only. On the Messages API, a tunneled server is reached through the MCP connector, and the request must carry a beta header. Beta headers give a request access to experimental features and new model capabilities that have not yet joined the standard API.

*Fix.* Send one of `mcp-client-2026-11-21`, `mcp-client-2026-09-15` or `mcp-client-2025-11-20`. A single value is enough. This Python SDK request uses the last of them with `claude-opus-5-6`:

```python
client = anthropic.Anthropic()

response = client.beta.messages.create(
    model="claude-opus-5-6",
    max_tokens=1000,
    messages=[{"role": "user", "content": "Use the hello tool to greet tunnel."}],
    mcp_servers=[
        {
            "type": "url",
            "url": "https://echo.YOUR_TUNNEL_DOMAIN_HERE/mcp",
            "name": "echo",
        }
    ],
    tools=[{"type": "mcp_toolset", "mcp_server_name": "echo"}],
    betas=["mcp-client-2025-11-20"],
)
```

*Also check.* The request must be made in the workspace where the tunnel was created. The value `mcp-tunnels-2026-06-22` is a separate beta that belongs to the Tunnels API, and it is not among the three headers listed for the Messages API.